**The "Workflow keyword trigger" setting**

"Workflow keyword trigger" is a `/config` setting added in Claude Code 2.1.157 (May 29, 2026) to stop the word "workflow" in a prompt from triggering a dynamic workflow, a run in which Claude orchestrates many background agents. That version also made backspace, pressed right after the trigger keyword, dismiss the workflow request just as alt+w did, rather than delete a character. Version 2.1.160 (June 2, 2026) then renamed the keyword from `workflow` to `ultracode`.